A missing key and a `null` value mean different things when parsing list responses from Claude Managed Agents (beta). For the backward cursor, `null` says that the endpoint can page backward and this is the first page. Absence of the key says that the endpoint has no backward pagination at all. At present only `GET /v1/sessions` falls in the first category, so a parser that requires the key would fail on lists from other endpoints. The field in question is `prev_page`, the cursor for the previous page.